**Q: Quick sorting exercise: chats, projects, files, batches, keys, service accounts. Which Claude org holds which?**

Sort them by organization type:

| Organization | What it holds |
|---|---|
| Claude Enterprise organization | Members, chats, projects, files |
| Claude Console organization | Members, service accounts, Developer API keys, workspaces |
| Workspaces inside a Claude Console organization | Files, batches, limits |

Files appear on both sides. A Claude Enterprise organization, used for Claude apps such as claude.ai, holds them alongside chats and projects. A Claude Console organization, used for building with the Claude API, keeps them inside its workspaces. The default workspace has files, batches, and limits, and the other workspaces also have members.